An automated comment has appeared on Hana's pull request, with green check marks, a yellow warning sign and a red cross beside various URLs. She has ten minutes before a meeting and needs to know which items are mandatory.

The link-review command in the anthropics/claude-cookbooks repository, defined in `.claude/commands/link-review.md`, specifies a report format with three categories:

- ✅ Valid and well-formed links
- ⚠️ Links that might need attention (e.g., HTTP instead of HTTPS)
- ❌ Broken or problematic links that must be fixed

The wording tells Hana where to start. Anything marked ❌ must be fixed, while a ⚠️ item, such as an HTTP address, might need attention. The ✅ links are valid as written. Had every link looked good, the command would have asked Claude for only a brief confirmation.